No extra detail and no qualifier accompany the HIPAA status for prompting Claude directly; the entry consists of the word "Eligible". A developer who looks for a scope description like the one given for zero data retention, which covers standard response-generating calls and has restrictions for Covered Models, finds the HIPAA details field empty. The endpoint that this status applies to is `/v1/messages`, served by Claude Platform's Messages API.